**A coworker told me Anthropic only ships a Python library for Claude. True? My backend isn't Python.**

No. Claude Platform offers client SDKs, meaning client libraries for calling the Claude API from your own code, for Python, TypeScript, C# and other languages. The quickstart also has working examples for Java, PHP, Ruby and Rust. These commands install the PHP, Ruby and Rust SDKs in a project.

PHP:

```bash
composer require "anthropic-ai/sdk" "guzzlehttp/guzzle:^7"
```

Ruby:

```bash
bundle init
bundle add anthropic
```

Rust:

```bash
cargo add anthropic
cargo add tokio --features macros,rt-multi-thread
```

Reference documentation for the client libraries is at https://platform.claude.com/docs/en/cli-sdks-libraries/overview. You can also make a request without an SDK by using cURL or the `ant` CLI, Claude Platform's command-line tool.